Mechanics at a bike-repair chain consult a Claude API assistant that carries a thick service manual in every prompt. They ask something, go tighten a bolt, and return minutes later. The developer wants to stop paying in full for the repeated manual and has three questions: how to switch reuse on, how long stored content lasts, and how to find out why savings fall short.

The feature is prompt caching, and its Claude Platform documentation at platform.claude.com/docs/en/build-with-claude/prompt-caching covers those three topics: setup, cache lifetimes and diagnostics.

Lifetimes deserve attention here because a person waits between turns. For that situation, Anthropic's cost guidance is to count the gaps between requests and then pick the cache duration. Savings estimates should use the rates of the specific model, since the price of a cache read differs from one Claude model to another.